# Fast Mode and Batch Mode in Zoom Scribe, Compared

The `scribe` skill of the partner-built Zoom plugin for Claude (anthropics/knowledge-work-plugins on GitHub) pairs each of two Zoom Scribe transcription modes with its own situation, flow and typical uses.

| | Fast mode | Batch mode |
|---|---|---|
| Recommended when | A user uploads one file and expects a transcript immediately | Call archives or media libraries already live in S3 |
| Starting point | The browser uploads the file to the developer's backend, which generates a Build JWT | The developer builds a batch request with an input prefix and an output prefix |
| Call | `POST /aiservices/scribe/transcribe` | `POST /aiservices/scribe/jobs` |
| Following progress | The flow lists no tracking step | Webhook or polling, then `/jobs/{jobId}/files` for per-file success or failure |
| Final step | The backend returns transcript JSON to the caller | Outputs are ingested into search, analytics or storage |

## What the transcripts feed

For on-demand transcription in fast mode, the skill names four common downstream uses: post-call summaries, ticket enrichment, searchable clip libraries, and internal review or handoff notes.

Its list for batch transcription of S3 archives also has four entries: compliance and audit logging, searchable webinar or podcast archives, bulk transcript backfills, and QA scoring inputs.

Search appears on both lists in different forms. A searchable clip library is listed as a use of single uploads, while a searchable webinar or podcast archive is listed as a use of batch jobs over media already stored in S3.